**How to Call Claude Haiku 5.5 for Ticket Classification in Python**

These steps use the Anthropic Python SDK to send a support ticket classification prompt to Claude Haiku 5.5 and pull the reply text out of the response. They assume `classification_prompt` is a string containing the ticket and instructions to answer in `<summary>` and `<intent>` tags.

**1. Create the client and name the model.**

```python
import anthropic

client = anthropic.Anthropic()
DEFAULT_MODEL = "claude-haiku-5-5"
```

**2. Send the prompt as a single user message.**

```python
message = client.messages.create(
    model=DEFAULT_MODEL,
    max_tokens=2048,
    output_config={"effort": "low"},
    messages=[{"role": "user", "content": classification_prompt}],
    stream=False,
)
```

The request caps output at 2048 tokens and sets effort to `low` through `output_config`. Streaming, which delivers a response piece by piece, is turned off with `stream=False`, since the parsing step works on the complete reply in one pass.

**3. Stop on a refusal.**

```python
if message.stop_reason == "refusal":
    raise RuntimeError("Claude declined to classify this ticket.")
```

A `stop_reason` of `"refusal"` signals that Claude declined the request. Such a response lacks complete text, so the check comes before any parsing.

**4. Select the text block.**

```python
summary_and_intent = next(
    (block.text for block in message.content if block.type == "text"), ""
)
```

`message.content` is a list of content blocks, each with a `type`. This expression walks the list, takes the text of the first block whose type is `text`, and yields an empty string when none exists. The variable `summary_and_intent` now holds the tagged reply, ready for the summary and intent to be extracted.